`claude self-hosted-runner setup`, run with no arguments on macOS or Linux, behaves differently as of Claude Code 2.1.332. It asks for the environment key in the terminal before Claude starts, and the key is hidden while it is being pasted. The form of the command that triggers this prompt is:

```bash
claude self-hosted-runner setup
```